`ant apply`, a command of the `ant` CLI, syncs Claude Managed Agents definitions that are kept as version-controlled files. It covers both agents and environments. This route is the recommended one, ahead of calling `client.beta.agents.create` or `client.beta.environments.create` from TypeScript. In-code creation remains available for cases where provisioning has to be programmatic, and in production such a create call belongs in setup rather than in the request path.

```bash
ant apply
```